The in-app skill viewer in Cowork previews individual files up to 1 MB in size. A larger file still appears in the file list, but it is labeled "too large to preview". The cap affects only what the viewer displays: files above 1 MB remain available to Claude at runtime.